**Q: Rolling out Claude Code on Claude Models on Google Cloud (Anthropic managed) to my whole team. Can I log in once and be done?**

No, every developer authenticates separately. A team rollout has three parts. First, place the provider's `env` block, with your own IDs, in a managed settings file on each developer's machine:

```json
{
  "env": {
    "CLAUDE_CODE_USE_ANTHROPIC_GOOGLE_CLOUD": "1",
    "ANTHROPIC_GOOGLE_CLOUD_PROJECT": "my-project-id",
    "ANTHROPIC_GOOGLE_CLOUD_WORKSPACE_ID": "wrkspc_01ABCDEFGHIJKLMN"
  }
}
```

Second, grant each developer the `roles/claude.user` IAM role on the Google Cloud project. Third, ask each person to run `gcloud auth application-default login` on their own machine.